**On-call runbook question. If a freshly deployed Skill version flunks its evals in prod, do we patch forward or back out?**

Back out, and do it immediately. When a new version of an Agent Skill fails evaluations in production, revert to the last known-good version right away. A fix can follow later as another update, which means another full security review and a full evaluation run before promotion.

Your runbook needs one precondition for this to work: the previous version must still be available as a fallback, so maintain it after each promotion. Since production agents on the Claude API should be pinned to specific Skill versions, reverting means returning them to that earlier version.